A status report alone says where a project stands but omits why an approach was abandoned. A summary for continuing a conversation should hold both: the difficulties met and their handling or resolution, the approaches proposed, attempted, or shelved and why, the matters already covered, settled, or completed, and everything still open, unresolved, promised, or expected to happen next. On Claude Platform, these requirements are four of the six items in the client-side compaction instruction, the prompt recommended when an application summarizes Claude Fable 5.1 conversations in its own code.